**Listing data through the Claude Admin API works with my key. Will the same key let me invite members and set up federation rules?**

Probably not those two. The Admin API takes three credential types: a Console Admin API key, an access token carrying the `org:admin` scope, or a personal key or service account key scoped to the organization. Some operations are narrower than that.

The endpoints for service accounts, federation issuers, and federation rules accept an `org:admin` access token and nothing else. In a Claude Console organization, sensitive actions follow the same restriction by default, and inviting a member is one of them. For the invites and the federation rules you have planned, get an `org:admin` access token, and keep the key for the other calls.